Picture an application that sends a set of chart images along with a long report and asks for a written analysis in one synchronous Messages API call. It needs a model that reads both images and text, answers in text, works within a 1M-token context window and can write up to 128K tokens. Claude Mythos 5.2 meets that description for verified organizations; its reply cannot exceed the 128K ceiling on such a call.